Which agents get reviewed for risks can be decided at two moments in self-hosted Claude Managed Agents. The first comes while you enable risk detection: after **Turn on risk detection** is clicked on the console's **Risk detection** page, you exclude agents by unchecking them. The second is any later point when the list should gain or lose an agent. For that change, open **More actions** (⋯), where the option is **Select agents**.